**The Rivet compatibility table**

The Rivet SDK skill in the partner-built Zoom plugin for Claude recommends keeping a local compatibility table for Zoom Rivet with four dimensions:

```
rivet_version x modules_used x auth_flows x receiver_type
```

The table crosses the Rivet version with the modules in use, the auth flows and the type of receiver. It is one of the recommendations that follow from the skill's validation of Zoom's Rivet repositories.